**Are `iss`, `tenant` and `sub` independent values in a Claude Managed Agents grant? And can I decode a company name from the ID?**

They are linked, and the ID is opaque, so don't try to read meaning from it. In a workload authorization grant (beta, available by request), `iss` is the customer's issuer URL, `tenant` is the ID at the end of that URL, and `sub` identifies the agent and is built from `tenant` and `agent_id`:

```json
{
  "iss": "https://identity.anthropic.com/issuers/iss_abcdefghijklmnopqrstuv",
  "tenant": "iss_abcdefghijklmnopqrstuv",
  "agent_id": "agent_011CYm1BLqPXpQRk5khsSXrs",
  "sub": "wimse://identity.anthropic.com/issuers/iss_abcdefghijklmnopqrstuv/agent/agent_011CYm1BLqPXpQRk5khsSXrs"
}
```

Anthropic sets all four claims. To learn who the customer is, match `iss` against the issuer URL you stored with their account. To identify an agent, use the combination of `iss` and `sub`.